**Team convention: generated Managed Agents code ships with a starter rubric**

*Scope.* This convention covers Python client code for Claude Managed Agents (beta) in which a session's job is one deliverable. Such a session begins with a `user.define_outcome` event, whose `rubric` field is required. A separate grader scores the agent's work against that rubric.

*Rule 1: an absent rubric gets written, and the outcome stays.* If the requester has a known-good example of the artifact, have Claude analyze it and derive criteria from the analysis. If only a task description exists, draft criteria from it and add a comment marking them for tuning.

*Rule 2: five to ten criteria.* Together they address format, required content and the quality floor.

*Rule 3: each line must be gradeable alone.* The grader scores criteria independently, so a line such as "data looks good" yields noisy loops. Prefer the style of "CSV has a numeric `price` column".

```python
# Starter rubric drafted from the task description - tune before relying on it
RUBRIC_MD = """
- Output is a single .csv file with a header row
- CSV has a numeric `price` column
- CSV has `supplier` and `part_number` columns
- Every supplier named in the task appears at least once
- No `part_number` value is repeated for the same supplier
- No cell in `price` is empty
"""

client.beta.sessions.events.send(
    session_id=session.id,
    events=[
        {
            "type": "user.define_outcome",
            "description": "Compile a CSV of bearing prices from suppliers A, B and C",
            "rubric": {"type": "text", "content": RUBRIC_MD},
        }
    ],
)
```

The six lines divide evenly: the first two fix the format, the next two require content, and the last two set a minimum for quality.